Claude in Claude.ai can explain which red flags deserve investigation when a reader has no access to a paper's raw data. Examples include methodological inconsistencies, suspiciously round numbers and statistical choices that don't match the study design. The request works as a follow-up to a verification: the user asks Claude to teach, based on what was just found, the warning signs to look for in other papers in their field.